**Why a plugin monitor that uses user configuration won't start**

When a background monitor in a Claude Code plugin fails to start, check whether its command refers to a value the user entered for the plugin, as in `${user_config.api_url}`. Any `${user_config.*}` reference prevents the launch. Reading `CLAUDE_PLUGIN_OPTION_<KEY>` is no workaround, since Claude Code doesn't pass it to monitor processes. What a monitor's `command` can use is `${ENV_VAR}` from the environment and the plugin path variables, including `${CLAUDE_PLUGIN_ROOT}`.